A comic book studio's pipeline has a lead agent that delegates to a lettering checker and a continuity checker. For a holiday special, the developer replaced the system prompt for one run with new style rules. The lead followed them, and both checkers went on as before.

This matches how overrides work in a multiagent Claude Managed Agents session. Session overrides, set with `agent_with_overrides` at creation, apply to the coordinator (the lead agent) and to its `{type: "self"}` copies. Roster agents referenced by ID, such as the two checkers, always use their own as-created configuration.

When planning a one-off run, the developer should sort the roster by how each entry is declared. A `{type: "self"}` entry picks up the overridden values, and an entry referenced by ID does not. The overrides also leave the coordinator's stored agent resource and its version unchanged.